**Q: I've logged months of counts in a Claude widget on my Android phone. They're synced to my account, aren't they?**

They aren't. Counts, lists, and other things you enter in a custom Claude for Android widget (beta on Pro, Max, and Ultra) are saved on the device where you entered them. They don't sync to another device and aren't in your backups. A widget can send them to a site you allowed, a connected app, or Claude.

You lose that data if you sign out of Claude or your session ends, for example when it expires or you use Log out of all devices. Uninstalling Claude or clearing its storage erases it too, as do other events such as moving to a new phone or deleting the widget.